**The job details arrived, but the dog's name didn't**

Owen, a landscape designer, moved his context from another AI service into Claude. Afterward, his memory included his client projects and planting software, while his dog's name and weekend cycling habit were missing.

This matches how Claude's memory is designed. It focuses on work-related topics so that Claude is more effective as a collaborator, and as a result Claude may not retain imported personal details unrelated to work. This holds in both the new memory experience, available on Free, Pro, Max, Ultra, Team and Enterprise plans, and the legacy experience that a small number of Team and Enterprise organizations still use. To add something specific, Owen can go to **Settings > Your Claude**, select "Manage" next to **Your memory**, and add it there.